**Q: Funny thing: my Artifact download from the Compliance API arrived named `cart_abc123.txt`, and it clearly isn't plain text. How do I tell what I actually received?**

Read `Content-Type` instead of the extension. The Download Code Artifact Content endpoint (`GET /v1/compliance/apps/code/artifacts/{artifact_id}/content`) names the file through an RFC 5987 header:

```
Content-Disposition: attachment; filename*=utf-8''<name>
Cache-Control: no-store, private
```

`<name>` is `{artifact_id}.zip` for a ZIP archive. For anything else it is `{artifact_id}.txt`, whatever the content is, so the `.txt` ending only tells you that the response is a single file rather than a ZIP archive. `Content-Type` is `application/zip` for a ZIP archive and otherwise the stored MIME type of the content. The response also carries the `Cache-Control` value shown above.